A read-only failure when committing from a sandboxed Claude Code session on macOS or Linux can come from the worktree involved. If the session neither started in that worktree nor was given it, the commit fails, and a location within the project makes no difference. Claude Code 2.1.323 introduced this on November 12, 2026, and applied the same read-only failure to three commands: `git worktree add`, `move` and `remove`.